The migration script at a film-subtitle timing service ends with two adjacent lines: one flags a studio as eligible again, and the next points the studio's traffic at the new workspace. A reviewer asks whether anything belongs between them.

A wait does. The service is moving the studio from zero data retention (ZDR) to Enterprise Frontier Safeguards (EFS) on Claude Platform, which involves removing the mark made under only the ZDR terms and marking the customer again. The new mark is not the final step. The service next checks the studio's status, and it waits for Anthropic to approve the studio's user profile before moving any requests to a workspace with EFS on.

The script should therefore stop after the mark and leave the traffic switch for when the approval has come through.